**Scope of the command channel in the Zoom Video SDK for Web**

The command channel, which carries custom signaling between participants in the Zoom Video SDK for Web, is session-scoped. It does not span different sessions. The Zoom plugin's video-sdk/web skill, based on SDK v2.3.x, spells out the consequence: both the sender and the receiver must be in the same session. Web apps reach the channel through `getCommandClient()` after `client.join()`.